**In Anthropic's finance plugin, a variance has to break both the dollar limit and the percentage limit before the variance-analysis skill flags it, doesn't it?**

One is enough. In the skill's recommended threshold framework, the trigger for every comparison type is "Either exceeded," so passing the percentage threshold or the dollar threshold calls for investigation. The dollar threshold is organization-specific, and the recommended percentages depend on the comparison. Actual vs budget uses 10%, actual vs prior period uses 15%, actual vs forecast uses 5%, and sequential month-over-month comparisons use 20%. The forecast threshold is therefore the tightest and the month-over-month threshold the loosest. The skill adds that qualified financial professionals should review all analyses before they are used in reporting.